Hours and budget both drain quickly when people review a large document set by hand, as in a due diligence exercise, a contract analysis project, or litigation discovery. Efficiency is crucial in those three tasks, so they benefit in particular from a tool that can summarize vast amounts of legal documents rapidly. Wanting that speed at an affordable cost is a key indicator for employing an LLM (large language model) such as Claude.